Tenant isolation is required of Constrained Offerings by the Anthropic Cyber Defender Program Requirements (version 1.0, effective November 16, 2026). The customer must logically isolate each Approved End Customer's Inputs, Outputs, files, artifacts and model context from those of every other Approved End Customer. Model context includes any session, memory, cache, retrieval index, and tool or agent state used with a Program Model. The isolation must ensure that no Approved End Customer's data or activity can reach a Program Model invocation made for another, or affect any Output or deliverable provided to another.